**Q: Quick one: beta header for managing Claude Tag Bundle plugins? And does any plan work?**

The header value is `experimental-claude-tag-2026-10-21`. Bundle plugin management belongs to the Claude Tag API, which is in beta, and only Claude Enterprise organizations can use it.

A Claude Tag Bundle gives Claude tools in the Slack channels and workspaces that it's attached to, and it can load plugins into Claude's sessions. With the API, a Claude Enterprise organization can handle those plugins from its own systems in three ways: read which plugins a Bundle holds, add plugins to it, and remove plugins from it.